**Q: New admin here. We point Claude Desktop on 3P at a gateway. Which host actually receives what our users type?**

Conversation content in Claude Desktop on third-party (3P) goes to the host whose purpose is model inference. With the Gateway provider, that is the host of the URL you set in `inferenceGatewayBaseUrl`, so allow that host on your perimeter firewall. If the URL names a port other than 443, the list exported from the **Egress** section of the in-app configuration window shows it as `host:port`.

The same principle holds for the other providers: allow the hosts for the provider you configured, and the model inference host among them is where conversation content goes. On Amazon Bedrock, for instance, it is `bedrock-runtime.<region>.amazonaws.com` unless `inferenceBedrockBaseUrl` is set.